**escalation-flagger and SaaS reviews**

The escalation-flagger skill is the commercial-legal plugin's router for issues raised during a saas-msa-review pass, in Anthropic's claude-for-legal repository. The saas-msa-review skill runs SaaS-specific checks on a subscription agreement. If any of those checks hits the team's "never accept" list or its escalation-trigger list, escalation-flagger routes the item. Both lists are part of the team's playbook, stored in the plugin's practice profile at this path:

```
~/.claude/plugins/config/claude-for-legal/commercial-legal/CLAUDE.md
```